Tomás has just merged freshly generated code into Anthropic's C# SDK. The test run is green, but he recalls a warning scrolling past in the output and wonders whether there is cleanup left to do.

There may be. In the anthropic-sdk-csharp repository, generated `*ServiceTest` methods that are wrapped by a `[Theory] + [AnthropicTestClients]` method in a `*MultiClientTest` class have their own `[Fact]` attribute removed, since the wrapper runs them against every client flavour. Codegen puts `[Fact]` back on any method it regenerates. The check for this, `GeneratedTestConformanceTest`, only prints a warning and does not fail, so a passing run doesn't show that the attributes are correct. The CLAUDE.md guide asks contributors to re-strip `[Fact]` from wrapped services after a codegen update, which is what Tomás does before pushing.